**Ugh, my coding agent got cut off in the middle of an action and left me no notes on what it had done. Any way to get a proper wrap-up?**

A task budget is meant for this. It is a beta feature of the Claude API (header `task-budgets-2026-03-13`) that you set through `output_config.task_budget`, and it tells the model how many tokens the whole agentic loop may use. A supported model such as `claude-opus-5-5` then receives a running countdown of the tokens left. As the number shrinks, it uses the signal to prioritize the remaining work and finish gracefully, for instance by summarizing what it found or reporting progress, instead of cutting off mid-action. The budget is advisory, and the recommendation is to set it generously and let the model pace itself.